Programmatic tool calling moves a series of tool calls into code that Claude runs, and only the filtered result of those calls is added to the context. It is one of the input-trimming levers on Claude Platform. Anthropic's documentation for the feature reports that on agentic search benchmarks it used 24% fewer input tokens and also achieved a higher score, so the token reduction there came without a loss of quality.